An insurance claims company is connecting its Claude workspace to an Amazon S3 bucket in its own AWS account. Its Organization Admin can use the Claude Console, but a separate infrastructure engineer runs everything in AWS. They need a clean handoff.

This setup is customer-owned storage in Enterprise Frontier Safeguards (EFS, in beta), which keeps a workspace's Sealed Safety Data in the customer's bucket. The admin opens the **Connect storage** dialog, enters the bucket's details, and stops at **Create in AWS**. That step supplies the setup file and its commands with the company's values already filled in.

The admin should save both right away, because the Claude Console doesn't show them after **Test setup**, the dialog's check of the setup, passes. The admin then sends the file and commands to the engineer, waits until the engineer has finished running them, and clicks **Test setup**.